Tomás moved abroad for work and wants to support education charities both in his new city and in the country where he grew up. The directories he has tried so far list organizations in only one country.

Claude's Benevity connector covers both sides of his search. The Benevity database that Claude reaches through the connector includes nonprofit organizations worldwide, and keyword search works for local as well as international organizations. On a paid Claude plan, Tomás can enable Benevity under Settings > Connectors and ask Claude for education nonprofits in each place. The profiles include geographic focus, which shows him where each organization works.